**Q: So I hooked up our Slack workspace to Claude a while back, and now it keeps DMing me with ideas for channels to add it to. Friendly, but I don't need them. How do I make it quit?**

Those messages come from Claude Tag. About once a week, Claude sends a direct message to the person who connected the Slack workspace, suggesting public channels it could be added to. You receive them because you made the connection.

To end them, open any one of those messages and select **Stop these suggestions**. It doesn't have to be the most recent message, since the option works from any of them.